**Single-case overgeneralization**

Single-case overgeneralization is the most common way to make the score go down when hill-climbing a Claude-powered app against an eval. It happens when a pattern seen in one failure prompts a rewrite of the whole prompt. Three habits counter it. The analyzer, which reads failures and motivates changes, cites the traces behind each change. It describes the behavior instead of pasting the failed cases' content into the prompt. And it scales the change to the number of cases showing that behavior.